Coming from another stack, a new hire at a job-board startup wants to run a bit of code around each call that the résumé feedback tool makes to Claude. A Java colleague tells her to use an interceptor. A Python colleague says to use middleware. She wonders which one to learn.

Both words name one hook in the Anthropic SDK. Its purpose is to intercept and modify the requests that the SDK sends and the responses that it gets. The hook runs her code at two moments: before the HTTP client sends the request, and after the HTTP client receives the response.

The registration calls reflect the two names. In the Java SDK she would write `.addInterceptor(first)` when creating the client. In the Python SDK she would write `Anthropic(middleware=[first])`. In both, `first` is her own code.